**Add secret** is the control for storing a network secret, an API key or token, on a Claude Code cloud environment. Open the environment for editing at claude.ai/code and, in the **Edit cloud environment** dialog, select the **Network secrets** row. Select **Add secret**, complete the form, and select **Add**. The secret is saved at that point, without the dialog's **Save changes** button. You add secrets one at a time and can't view a value again once it's saved. To change a secret's hosts, delete it and add it again.